# Model setup methods in scvi-tools 1.x and the packages behind them

In scvi-tools 1.x, each model has its own setup method. The environment reference of the scvi-tools skill in Anthropic's Bio-Research plugin, `environment_setup.md`, shows the call for six models.

```python
scvi.model.SCVI.setup_anndata(adata, layer="counts", batch_key="batch")
scvi.model.SCANVI.setup_anndata(adata, layer="counts", batch_key="batch", labels_key="cell_type")
scvi.model.TOTALVI.setup_anndata(adata, layer="counts", protein_expression_obsm_key="protein")
scvi.model.MULTIVI.setup_mudata(mdata, rna_layer="counts", atac_layer="counts")
scvi.model.PEAKVI.setup_anndata(adata, batch_key="batch")
scvi.external.VELOVI.setup_anndata(adata, spliced_layer="spliced", unspliced_layer="unspliced")
```

The first line prepares the dataset `adata` for scVI, and `model = scvi.model.SCVI(adata)` follows it. The scANVI call repeats the same arguments and adds `labels_key="cell_type"`. For totalVI, the call keeps the counts layer and passes `protein_expression_obsm_key="protein"`. PeakVI has the shortest call, with a batch key as its only keyword argument.

MultiVI is the one model of the six that uses MuData. Its method is `setup_mudata`, and it receives `mdata` along with an RNA layer and an ATAC layer. The reference installs MuData support for multiome data with `pip install scvi-tools mudata muon` and requires mudata 0.2.0 or later for MultiVI. It also credits anndata 0.9.0, the minimum for that package, with improved MuData support.

The veloVI class sits in `scvi.external`, and its setup names a spliced and an unspliced layer. It requires scvelo at version 0.2.5 or later.

Spatial analysis has a separate installation option, `pip install scvi-tools scanpy squidpy`, run in a Python 3.10 Conda environment called `scvi-spatial`.

The remaining minimums are scvi-tools 1.0.0 (required for the current API), scanpy 1.9.0 ("HVG selection improvements") and torch 2.0.0 (performance improvements). Pinning versions is the reference's advice for reproducibility.